**Composable test servers in the MCP Inspector repository**

The composable test servers ship in the MCP Inspector repository together with JSON configs. They reproduce each protocol era locally: legacy MCP from before the 2026-07-28 revision, and modern MCP as of it. Building them takes three steps, which clone the repository, install and build it, and then run the `test-servers:build` script from `clients/web`:

```bash
git clone https://github.com/modelcontextprotocol/inspector
cd inspector && npm install && npm run build
cd clients/web && npm run test-servers:build && cd ../..
```